**`cloudflared`: command, token and network namespace**

`cloudflared`, in the Docker Compose file for MCP tunnels on Claude Platform (research preview), is defined by three settings that work together:

```yaml
cloudflared:
  command: tunnel --no-autoupdate run --url http://localhost:8080
  environment:
    - TUNNEL_TOKEN
  network_mode: "service:mcp-proxy"
```

The command targets `http://localhost:8080`. The tunnel token arrives through the `TUNNEL_TOKEN` environment variable. The `network_mode` line makes the container share the network namespace of the `mcp-proxy` service, which is the reason that `localhost` address reaches the proxy.